**MCP Inspector CLI flags that control how an invocation runs**

`--connect-timeout`, `--format`, `-q` / `--quiet`, `--output`, `--output-format`, `--app-info`, `--advertise-apps`, `--strict`, `--verify`, `--require-digests` and `--completion <shell>` make up the "how to run it" group in the MCP Inspector. They are defined only by the CLI client (`mcp-inspector --cli`), not by the web or TUI clients. The `<shell>` value for `--completion` is one of `bash`, `zsh` or `fish`.